**Editing a telemetry destination from the terminal**

To modify, create, disable, or remove a telemetry destination from a shell, first make sure `ANTHROPIC_API_KEY` is not set, then authenticate as an admin through an `ant` CLI sign-in or use a service account's `org:admin` token. The Claude Console can also make these edits. An API key cannot: as of December 9, 2026, Console API keys, including Admin API keys, were limited to viewing and testing destinations.